"Skipped" appears beside seven rows in the speed write-up for a school-timetable question bot on the Claude API, and the next maintainer cannot tell a dead end from an idea worth revisiting.

In a measured latency search, which weighs many changes on an eval, the options table marks such levers "not tried" and attaches one of eight reasons:

1. doesn't apply here
2. not available
3. already in the baseline
4. not asked for
5. small expected gain
6. above your cost limit
7. out of budget
8. needs an eval

The baseline is the current setup. "Above your cost limit" comes with the lever's price. "Not available" should be confirmed on the lever's freshly fetched documentation page, never on a cached availability list alone, because the eval never gets to correct a skip.